**Q: Which scopes do the connector endpoints in the Claude Admin API require?**

It depends on whether you are reading or writing. Reads, such as listing an organization's connectors and connector requests, accept any one of three scopes:

- `read:connectors`
- `read:org_audit`
- `read:compliance_org_data`

Writes have a single requirement, the `write:connector_requests` scope. A script that only lists connector requests can work with one of the three read scopes, while a script that approves or denies requests needs `write:connector_requests`. Anthropic announced the connector endpoints on December 9, 2026, as a beta on Claude Enterprise plans that doesn't include HIPAA organizations.